"Where do the prompts live while we're not connected?" A junior engineer at a music catalog service is drawing a sequence diagram of the job that writes album notes. His code sends 5,000 requests, disconnects, and returns later for the answers, and the gap in the middle of the diagram puzzles him.

The job uses the Message Batches API, where a group of Messages requests is processed asynchronously. During that gap the data sits in server-side storage. Both the inputs and the outputs have to be held there until the batch completes and its results are retrieved, since the caller is not waiting on an immediate response. Request and response data is stored for up to 29 days after batch creation.

That required storage, together with the 29-day retention, is the reason batch processing is not eligible for zero data retention (ZDR).